**How to try clinical-note-extract for the first time**

The clinical-note-extract skill performs structured extraction from clinical notes, tying values to verbatim spans of text and returning nulls instead of guesses. It ships in Anthropic's Claude for Healthcare plugin, which is experimental: not validated for clinical use, not a medical device, and not meant to drive patient-care or coverage decisions without qualified human review.

1. Install the plugin.

```
/plugin marketplace add anthropics/healthcare
/plugin install healthcare@healthcare
```

2. Set up connectors for the code systems your schema names. A schema is the list of variables to extract, and it may name ICD-10, HCPCS, NPI Registry, or SNOMED/RxNorm/LOINC through a terminology server. Extraction still runs if a connector is missing. The affected fields stay `unvalidated`, and the completion report names the systems that lacked one.

3. Run the bundled example. The skill includes a synthetic pulmonology note, `sample-note.md`, and two sample schemas, `pft.json` and `ade.json`. Use this prompt:

```
Use clinical-note-extract on the sample PFT case
```

4. Follow the stages. `SKILL.md` moves through define, extract, validate and report. The schema is passed to `workflows/extract-batch.js`, which uses one no-tools worker per note to produce schema-enforced records. A validation pass then checks spans and looks up codes system by system before the report.

5. Run the evaluation to see accuracy per rule. The folder `evals/note-extract/` holds 9 synthetic adversarial cases spanning 15 trap types, and each gold (expected) field is tagged with the trap it tests.

```
bun evals/note-extract/scripts/cli.ts run
```